Business-pulse, a skill in Anthropic's small-business plugin that builds a one-page snapshot of a small business, includes a step for flagging risks proactively. In that step it has Claude scan the accounting ledger for invoices more than 30 days past due and report each with the customer, the amount and the number of days overdue. It also has Claude check HubSpot for two kinds of deal: those with no activity in 7 or more days, and those still open although their close date has already passed.